Marta maintains a skill for her accounting team and has just run two versions of it against each other with the skill-creator plugin from the anthropics/claude-plugins-official repository. She knows which output won, and now she wants the written breakdown of why one version did better. She isn't sure which file in the results folder holds it.

The file is `analysis.json`. In skill-creator, it is the output of the post-hoc analyzer, and it is located at `<grading-dir>/analysis.json`. The same grading directory also holds `comparison-N.json`, the output of the blind comparator, which records the winner and the rubric scores. Marta opens `analysis.json` for the strengths of the winning skill, the weaknesses of the losing one, and the suggestions for improving it.